**Taking Safety Cases means taking Transcripts too**

If you want a workspace's Safety Cases stored in your own cloud account, plan for its Transcripts to arrive alongside them, and the same holds in reverse. No setting separates the pair or points them at two buckets. To receive them, first make sure your bucket is able to, and then pick it for the workspace. This is how customer-owned storage works in Enterprise Frontier Safeguards (EFS), which is in beta.